**The `match` object of a Claude API federation rule**

`match` holds the conditions that a verified JWT must satisfy before a Claude API federation rule applies. At least one of `subject_prefix`, `claims` or `condition` is required, and a wildcard-only `subject_prefix` like `*` does not count. Every matcher field that is populated must pass. Setting `audience` alone is not sufficient, nor is an `iss` entry in `claims` that equals the issuer's own `issuer_url`.

```json
"match": {
  "claims": {
    "ref": "refs/heads/main",
    "repository_owner_id": "987654321"
  }
}
```